**Q: I wrote a validator that counts `cache_control` keys in the outgoing JSON and allows up to four. Why might it pass a message thread request that the API rejects?**

It misses breakpoints that aren't in the body. On a message thread (Messages API beta, header `message-threads-2026-08-12`), a continue request must leave out `system` and `tools`, yet any breakpoints that the create request placed on them count again toward the limit of 4 on every continue request.

Suppose the create request had one breakpoint on `system` and one on `tools`. A continue request with a top-level `cache_control` and two message-block breakpoints shows three in its JSON but totals five, which returns a 400 `thread_unsupported_request`. Have the validator remember the create request's `system` and `tools` count and add it to each continue request.